The monthly invoice for a Claude-powered horoscope and journaling app has outgrown its subscription income. The founder has been trimming prompts by hand and reading a few outputs afterward to guess whether anything broke.

The claude-api skill has a command for this goal: `/claude-api cost-optimize`, which is for cutting an app's spend while quality holds. Knowing that quality held requires a measurement, and `/claude-api build-eval` supplies it in the form of an eval: example inputs that the founder has reviewed, a script that runs the real app on them, a grading method and a baseline score.

When lower spend was the reason for building the eval, `/claude-api cost-optimize` is the follow-on once the baseline is delivered. Committing the eval is recommended so that it can be rerun. If the complaint were slow responses, the matching command would be `/claude-api latency-optimize`.